People discovery, company research, academic papers and comprehensive web search are the use areas that one Claude marketplace listing names for its plugin, adding "and more" after them. The listing says the plugin supports these areas by supplying MCP (Model Context Protocol) tools together with research skills. That plugin is Exa Deep Research, which uses Exa AI web search.